Under 5k tokens is what Claude spends to load a Skill's main how-to content, and that cost arrives only after a request matches the Skill's description. Before the match, the workflows, best practices and guidance remain on the filesystem. This content is written in the main body of `SKILL.md`, the central instruction file in the Skill's directory. Agent Skills on Claude Platform call it Level 2, the instructions that load when a Skill is triggered.